Quality patterns are techniques that the Workflow tool's description offers the model in Anthropic's orchestration mode example for the Claude API, where tasks are fanned out to parallel subagents. There are three. A verification wave sends a second set of agents to check what the first set found. A completeness critic is one agent that hunts for what the others missed. Multiphase sequencing runs understand, design, implement and review as separate workflow calls, with results read between phases.